**Local Claude Code sessions for uncertain tasks**

A local Claude Code session runs in Claude Desktop, the terminal, or an IDE on the user's own machine and gives immediate feedback, so the user can watch Claude work in real time and stop or redirect it. It is worth considering in place of a cloud session, which runs on cloud infrastructure without active supervision, whenever the user is thinking "I'll need to see how this goes first." Exploratory work with unclear requirements and tasks that need frequent course correction fall into this category.